The file `references/formatting.md` in the 3-statement-model skill is a formatting standards reference for financial models. The skill belongs to the model-builder agent plugin in Anthropic's GitHub repository anthropics/financial-services. Among its rules is a font color code that marks what kind of content a cell holds. Hard-coded inputs take blue font, formulas take black font, and links to other sheets take green font. Check cells are colored by their result: red if there is an error, green if balanced.